**Web fetch failing in Code on older Claude Desktop versions**

A web fetch in a Code session can fail on a Claude for Government device whose network blocks `*.anthropic.com`, even though sign-in and model inference keep working. The behavior applies to Claude Desktop before version 1.37937.0. In those versions, the tool begins by sending the page's hostname to a host under that domain, namely `api.anthropic.com`.